`serverName` in Claude Code's MCP denylist, `deniedMcpServers`, accepts any non-empty string that has no leading or trailing whitespace. That makes it possible to block a claude.ai connector by its display name:

```json
{
  "deniedMcpServers": [
    { "serverName": "claude.ai Slack" }
  ]
}
```

The entry blocks the Slack connector listed under that exact name, with no wildcards. Display names can change, so the entry is not a security control.